When an `ant` command against the Claude API behaves unexpectedly, the first question is often what actually went over the wire. The `ant` command-line tool answers that question the same way for every resource and action: rerun the command with `--debug` added. No command is excluded, so one habit covers messages, files, agents and sessions. For example, a developer who set custom headers through the `ANTHROPIC_CUSTOM_HEADERS` environment variable can confirm which headers went out:

```bash
ANTHROPIC_CUSTOM_HEADERS="X-Team: docs
X-Environment: staging" ant --debug models list
```